**One container per session in self-hosted Claude Tag**

A Claude Tag self-hosted environment runs Claude's Slack sessions on runners inside your network, and each session there should get its own container. The warning behind this rule is specific: sessions that share a container or a disk can read and change each other's local copies of transcripts and memory. That exposure includes memory from private channels and from group DMs.